More than 700 actions for contacts, calendars, deals, workflows, invoices, emails, social posts, AI agents and more make up the full set of MakeBox tools for GoHighLevel, by MakeBox's count in a Claude marketplace listing. A user who installs a plugin built around messaging still receives that whole set, the listing says, and is not limited to conversation features. The plugin in question is Conversations & SMS for GoHighLevel.